Kwame, a technical writer, forgets his team's keyboard shortcuts and wrote a `/keys` command in a Claude Code mod to print them. The list is a reminder for him and has nothing to do with the article Claude is helping to edit, so he wants it on screen without Claude reading it.

By default Claude reads the `text` that a mod's `command.run` hook returns. To print it for the user alone, the hook returns `{ text, isTextDisplayOnly: true }`, doesn't call `next`, and the `$.command.register` call leaves `immediate` off.

```javascript
on('session.start', async ($, e, next) => {
  await $.command.register({ name: 'keys', description: 'Show editor shortcuts' })
  return next(e)
})

on('command.run', { command: 'keys' }, async ($, e) => {
  return { text: 'Ctrl+K: insert link', isTextDisplayOnly: true }
})
```

If any of those conditions is missed, or Claude Code is older than v2.1.326, Claude can read the text.